**Q: Life happened and I skipped a bunch of scheduled sessions. What does the law-student study planner do about that? And what if I ever get ahead instead?**

The study-plan skill in the claude-for-legal law-student plugin covers both cases. It treats you as falling behind when sessions on the schedule are not appearing in `session_history`, the list in `study-plan.yaml` where completed sessions are logged. The skill gives Claude two options then: compress coverage, or note the gap and ask you about it. If you are ahead of the schedule, the instruction is to open up time for deeper drilling on your weak subjects. These adjustments happen on the next `/law-student:study-plan --update` run, or when any skill detects that the plan has gone stale.